On mobile and in notifications, only the opening line of a Slack message shows, and many people read Slack that way. A message should therefore carry whatever matters most in its very first line. That reasoning and the advice that follows from it come from `slack-messaging`, a skill on composing Slack messages that is included in the partner-built Slack plugin in the anthropics/knowledge-work-plugins repository.